A slash in a branch name changes how a developer fills in the **Source** step when submitting a plugin to Anthropic's directory. Pasting a link to a folder on a branch normally fills in the path and branch, but it's not the method to use here. The developer instead types the branch name into the **Branch or tag** field, or writes the **Repository** value as `owner/repo@branch`.